**Q: Surely federation variables take top priority in the Anthropic SDK once they're all set?**

They sit near the bottom. The SDK checks five credential sources in order and stops at the first one that yields a credential:

1. A constructor argument (API key, access token or credentials).
2. `ANTHROPIC_API_KEY` or `ANTHROPIC_AUTH_TOKEN`.
3. The configuration profile named by `ANTHROPIC_PROFILE`.
4. The Workload Identity Federation (WIF) variables: `ANTHROPIC_FEDERATION_RULE_ID`, `ANTHROPIC_ORGANIZATION_ID`, and `ANTHROPIC_IDENTITY_TOKEN` or `ANTHROPIC_IDENTITY_TOKEN_FILE`.
5. The active profile.

A full set of WIF variables therefore beats only the active profile. If your service seems to ignore federation, check the three higher slots first, including any credential variable set to an empty string, which can still occupy its slot.